**Q: I always put my cache breakpoint on the final block of the request. Now my requests end with one-turn system reminders. Same habit?**

Move it up. When a tool-loop request to the Claude Messages API ends with turn-scoped system messages (`clear_at: "next_user_message"`, beta header `mid-conversation-system-clear-at-2026-08-21`), put `cache_control` on the last `tool_result` block of the `user` message before them. A turn-scoped message's blocks shouldn't carry `cache_control`: once cleared, the message is never part of a cache key, so a breakpoint there could never match.

```json
[
  {
    "role": "user",
    "content": [
      { "type": "tool_result", "tool_use_id": "toolu_02", "content": "..." },
      {
        "type": "tool_result",
        "tool_use_id": "toolu_03",
        "content": "...",
        "cache_control": { "type": "ephemeral" }
      }
    ]
  },
  {
    "role": "system",
    "clear_at": "next_user_message",
    "content": "Request independent reads in one turn."
  }
]
```